A developer of an inventory-forecasting service adds a spending limit to a run that previously started fine, and creation now fails with a 400. The budget syntax is valid and the main agent's model has a public price. One of the helper agents, however, uses a model that has none.

Claude Managed Agents session budgets cap list cost, meaning consumption priced at public list rates, so models without a list price cannot be budgeted. Creating a budgeted session returns a 400 if the agent or any roster agent (one it may delegate to), including the advisor's model, uses an unpriced model. He can move every agent to a priced model or create the session without a budget.

A related case arises mid-run. If a running budgeted session's usage comes to include an unpriced model, changing the budget is rejected. Removing it with `budget: null` is the way to resume, and that removal is permanent.